**How official plugins' remote MCP servers are named in Claude Code telemetry**

A plugin from Anthropic's official marketplace can declare a remote MCP (Model Context Protocol) server at a fixed URL, and Claude Code v2.1.312 or later reports that server's real name on the OpenTelemetry cost counter, `claude_code.cost.usage`. Two limits apply. The tool in `mcp_tool.name` may remain `"custom"`. Also, a marketplace copy that Anthropic's registered source didn't supply, for instance one mounted from a seed directory in a cloud session, turns the server into `"custom"`. Otherwise `mcp_server.name` reads `plugin_<plugin>_<server>`.